An agent expected to find and read online sources needs its web tools turned on when it is defined in Claude Managed Agents (beta). A coordinator with a `{"type": "self"}` roster passes the same tools to its copies, so they can research the web too. Each tool gets a `configs` entry with its `name` and `"enabled": True`; the names are `web_search` and `web_fetch`, inside a toolset of type `agent_toolset_20260401`. In Python:

```python
tools=[{
    "type": "agent_toolset_20260401",
    "default_config": {"permission_policy": {"type": "auto"}},
    "configs": [
        {"name": "web_fetch", "enabled": True},
        {"name": "web_search", "enabled": True},
    ],
}]
```